A Claude API response may come back as a 400 `invalid_request_error` with these closing words:

```text
block_binding: Extra inputs are not permitted
```

Three remedies apply: supply the missing beta header, enable thinking, or take the field out. This message is what the API returns when a request sends the beta field `thinking.block_binding` without the header `thinking-binding-controls-2026-08-01`.